`chat_channel:read:admin` and `chat_channel:write:admin` are the only scopes in Zoom's classic `chat_channel` OAuth family that list Get retention policy of a channel. Update retention policy of a channel is narrower still, appearing under `chat_channel:write:admin` alone. The Zoom plugin's scope reference in Anthropic's knowledge-work-plugins repository shows neither API under the non-admin scopes `chat_channel:read`, `chat_channel:read:member` or `chat_channel:write`.